**`<title>` and `<desc>` on figures in `k12-check-for-understanding`**

`<title>` and `<desc>` are the two text elements that Anthropic's `k12-check-for-understanding` skill (anthropics/k12-teacher-skills) puts in every inline `<svg>` figure, since such a figure read back as text says nothing about what it shows.

```html
<title>4 groups of 3 dots each</title>
<desc>Four squares in a row. Each square contains 3
dots, for 12 dots in total.</desc>
```

The title names the structure in the terms the item is read in, so "4 groups of 3 dots each" is right and "dice" is not. The description supplies what a student needs to work the item from text alone. Both are student-facing and read at the grade's level.